**Does my own account's model access carry into Slack channels?**

*Q: I've been assuming that when I tag Claude in a team channel, it goes by whatever models my own Claude account has access to. A teammate says my account has nothing to do with it. Who's right?*

Your teammate is right as far as channels go. In a Slack channel, Claude Tag uses the list of models your organization allows, and that list applies regardless of your own account's model access. Having access to a model on your account doesn't add it to the channel's options, and the organization's list still governs if your account's access is different.

Claude Tag is available on Team and Enterprise plans. To check what a channel offers, ask in a thread there: `@Claude what models can I use here?`